**KeyError on `delta["citations"]` in my Python stream handler for the Claude API. What's the right key?**

Drop the "s". In a `citations_delta` event, the citation object sits inside `delta` under the singular key `citation`. The plural `citations` is the name of the list on the text block that you add it to. The object has fields such as `type`, `cited_text` and `document_index`, and the event's top-level `index` says which content block it belongs to. In the Python below, `event` is the parsed JSON of one `content_block_delta` event, and `blocks` is your own collection of content blocks keyed by index:

```python
delta = event["delta"]
if delta["type"] == "citations_delta":
    block = blocks[event["index"]]
    block.setdefault("citations", []).append(delta["citation"])
```